When a knowledge base is restructured, relative links between its articles hold up better than absolute URLs. That is the reasoning behind a recommendation to use relative links within the knowledge base itself. The advice comes from /kb-article, the skill that has Claude draft help articles as part of the customer-support plugin in Anthropic's knowledge-work-plugins repository on GitHub.